A cafeteria menu planner, built by an employee whose organization is HIPAA-enabled on Claude Platform, keeps returning a 400 error. The developer had copied code for showing live status lines during Claude's reasoning. He changed `display` away from `"titles"` to debug, yet the error remained, because the request still included this Python SDK argument:

```python
betas=["thinking-display-titles-2026-12-01"],
```

The copied code enables thinking titles, a beta Messages API feature that streams short lines about what Claude is working on. Titles aren't eligible for HIPAA readiness. In a HIPAA-enabled organization, any request that sends the titles beta header returns a 400 error, whatever the request is about.

The fix has two parts: omit the header, and use a display value other than `"titles"`. Removing only the header fails too, since `"titles"` without the beta header also returns a 400 error.